The weekly-prep-brief skill in the Common Room plugin does not research every meeting to the same depth. It tells Claude to research high-priority accounts at full depth, and it describes those as accounts that are large, have an open opportunity, or carry renewal risk. Lower-priority meetings and short meetings get 3–4 bullets each in the weekly briefing.